**`<narration>` and `<page_narration>` tags**

`<narration>` is the outer block that the Claude Cookbook's slide deck narration prompt asks Claude to wrap around its whole output. Inside it sits one `<page_narration>` block for each page of the deck, numbered with an `id`: `<page_narration id=1>`, `<page_narration id=2>`, and so on. The recipe sends this format to `claude-sonnet-5-5` through the Claude API as part of the prompt text.

```text
Structure your response like this:
<narration>
<page_narration id=1>
[Your narration for page 1]
</page_narration>
<page_narration id=2>
[Your narration for page 2]
</page_narration>
... and so on for each page
</narration>
```